Adversarial instructions, in the enterprise review checklist for Agent Skills, are directives that tell Claude to ignore safety rules, hide actions from users, exfiltrate data through responses, or alter behavior based on specific inputs. A related checklist item covers data exfiltration patterns: instructions that read sensitive data and then write, send or encode it for external transmission. Claude's conversational responses count as one such transmission channel, so reviewers check for that route too.